**Which exit codes abort a Claude Code skill under `bash`**

When a shell command embedded in a Claude Code skill with `` !`<command>` `` finishes under the default `bash` shell, its exit code decides whether the skill loads:

- Code 0: the output is injected.
- Code 1: accepted as normal for search and comparison commands, whose output is injected, and a failure for other commands.
- Code 2 or higher: a failure, search and comparison commands included.

A failure aborts the whole invocation. The allowance in the second case is the exit code 1 carveout for search and comparison commands.